**Access can switch repositories after a GitHub rename in Claude Tag**

A sync job that resends last quarter's repository list may swap one grant for another. Say `acme/web` was renamed `acme/web-old`, the Bundle already stores the new name, and a different repository that you're allowed to add became `acme/web`. Sending only `acme/web` grants the newcomer and drops `acme/web-old`, because it was left out. An `owner/*` entry behaves likewise when another connected GitHub organization takes a renamed organization's name. This is how Update Bundle Repositories treats an accepted former name in the Claude Tag API, which is in beta and limited to Claude Enterprise organizations.